A contractor new to a billing project asks Claude for a migration plan on day one and is told that inputs are missing. That is what the modernize-brief command of the code-modernization plugin instructs. Before writing, Claude reads `ASSESSMENT.md`, `topology.json` and the `.mmd` files beside it in the system's folder under `analysis/`. It never reads `TOPOLOGY.html`, which is only a viewer with the data minified inside.

Claude also reads `BUSINESS_RULES.md`, unless the move is an uplift, meaning a newer version of the same technology. An uplift keeps the code, so its Behavior Contract (what the new version must reproduce) is the recorded baseline, and `extract-rules` can wait.

When a required file is missing, Claude says so and stops. The files come from the `assess`, `map` and `extract-rules` steps, which the contractor must run first.